**Each of my Flutter widgets has its own Zoom event listener, which seemed like the cleanest design. Is that what's recommended?**

No. For the Zoom Video SDK, the Flutter troubleshooting guide in the Zoom plugin for Claude says to avoid scattering listeners across multiple widgets. It lists this under event callbacks that are not handled consistently, along with two related practices. One concerns timing: register the event listener before critical actions take place. The other concerns structure: centralize callback dispatch into one state path. Applied to your app, that means replacing the per-widget listeners with a single route through which SDK callbacks update state.